A production fix at Samuel's startup touches four places: the error in Sentry, the ticket in Jira, an in-house process that only his team uses, and an announcement in Slack. He carries information between them by hand while working in Claude Code.

Claude Code can combine several MCP servers into one custom workflow. MCP is the Model Context Protocol, and each server extends what Claude can do with tools, prompts, and resources. Samuel could set up a Sentry server to fetch production error details, a Jira server to read ticket requirements, a Slack server to notify the team when work is complete, and a custom server for the in-house process. He stops any running session, registers each server using `claude mcp add` with a name and a start command, and restarts Claude Code so that it connects automatically.